**Questions and Answers: Headings on Student Pages in `k12-lesson-differentiation`**

Anthropic's `k12-lesson-differentiation` skill turns an existing lesson into three tier documents for students and a plan for the teacher. Its output contract regulates the labels that students read, from the `title` and `eyebrow` fields down to subheadings.

**What is a tier called on a student document?**
It is called Group A for the below tier, Group B for the at tier, or Group C for the above tier. The group letter appears in the `title`, following the subject template.

**What goes in the `eyebrow`?**
The field keeps this form and contains no level wording:

```
"[Grade] [Subject] · [standard_code]"
```

**How does the teacher know which letter means which level?**
The teacher plan's tier labels, such as "Below (Group A)", carry the association. Grade-level labels count as teacher words, so they stay off student pages.

**Why does the standard code appear on all three tiers?**
The standard has to be named on every tier and not only in the teacher plan. As part of check O6, artifact alignment, the skill confirms that the exact `shared.standard_code` string is present in each tier document's `eyebrow`.

**Does O6 spend equal effort on content common to the tiers?**
It does not. Shared content is guaranteed by `from_shared` blocks, so the check is aimed at document-specific blocks and the prose of the plan.

**How is a scaffold prompt introduced?**
A short subheading in student-friendly words stands on its own line, for example "Observe the data first" or "Check your thinking." The prompt comes below it as an ordinary paragraph. A long bold label run into the text is never used, and the subheading describes the student's action rather than the teaching theory behind it.